**`anthropic.DefaultAsyncHttpxClient` and the other ready-made HTTP names**

`anthropic.DefaultAsyncHttpxClient` is one of four HTTP names that the `anthropic` Python SDK re-exports, the others being `anthropic.DefaultHttpxClient`, `anthropic.DefaultAioHttpClient` and `anthropic.Timeout`. Version 1.x leaves all four unchanged, and each already rests on `httpx2`, the fork of `httpx` that the SDK adopted. They are the preferred choice over importing `httpx2` whenever they let a module drop its `httpx` import completely.

```python
from anthropic import DefaultAioHttpClient, DefaultAsyncHttpxClient, DefaultHttpxClient, Timeout
```